**A library built for another major version of the `Anthropic` C# package**

A library that was compiled against one major version of the `Anthropic` package, but sits in an app that uses another, can go wrong silently, with no error to show it. The Anthropic C# SDK began catching this mismatch on 2026-11-19, in release 13.11.0. From that release, the failure appeared when the app built a client, and it took the form of an `AnthropicException`. A developer who meets it should rebuild the mismatched library or move to an upgraded version of it.